**Q: Is there one endpoint that just hands me the current ZDR eligibility CSV? I'm on the Python SDK.**

It takes two requests on the Claude API. First, list the versions of Anthropic's zero data retention (ZDR) eligibility list for the `efs_edc_20261119` policy with `limit=1`, which returns the newest one. Then download that version's file by its `id`, which starts with `elst_`:

```python
import anthropic

client = anthropic.Anthropic()

page = client.beta.user_profiles.eligibility_lists.list(
    policy="efs_edc_20261119",
    limit=1,
)

for version in page.data:
    file = client.beta.user_profiles.eligibility_lists.download(version.id)
    file.write_to_file("eligibility_list.csv")
```

Both requests need the `platform-efs-attestation-2026-11-05` beta. The SDK and the CLI send it for you, which is why the code doesn't mention it.